What should an ingestion job do when a Security posture activity from the Activity Feed of Anthropic's Compliance API holds something unfamiliar? An unlisted value gets passed through, whether it shows up in `action`, in `control`, or in some other field. An unexpected field gets ignored. The identifier of the security control, for instance `oauth_conditional_access`, is to be handled as an opaque string, and it arrives in the `control` field.